# Operations and territory: two questions about every Plugins API key

A plugin is a package of skills, commands, MCP servers and similar components that extends Claude for an organization's members. The Plugins API manages plugins for Claude Enterprise organizations. Claude Platform (Claude Console) organizations and organizations with HIPAA readiness enabled cannot use it. A key's power can be described by answering two separate questions.

## Which operations may the key perform?

Reading means the `GET` endpoints, which include downloading a version's archive. Three scopes open them: `read:plugins`, `read:org_audit` and `read:compliance_org_data`, the third only while the Compliance API is on. Marketplace validation, the check of marketplace content before it is connected, is granted to just one of these three, `read:plugins`.

Writing means the `POST` and `DELETE` endpoints, and `write:plugins` covers all of them along with marketplace validation. It brings no read access. Because scopes can be combined on one key, a publisher that uploads a plugin and then looks it up is issued `read:plugins` and `write:plugins` together.

## Which organizations may the key touch?

The two `plugins` scopes are local: such a key reads and writes the organization where it was created and no other. Naming a different organization in the `organization_id` query parameter of a read produces `404`, the same answer given to any key that can't read linked organizations.

Wider reach exists for companies whose Claude organizations are linked under one parent. A `read:org_audit` or `read:compliance_org_data` key created for all linked organizations can add `organization_id` to any `GET` request and read a linked organization, provided that organization has access to the Plugins API.

Writes never accept `organization_id`. Changing plugins in a linked organization therefore takes a `write:plugins` key that was created in that organization.